# Scenario: a Claude Code status line for pacing a long working day

A developer who spends hours in Claude Code wants one row that shows the session's settings next to the capacity still available. Her status line script reads the session JSON from stdin, and Claude Code displays the result at the bottom of the interface.

She starts with room in the context window. `context_window.remaining_percentage` equals 100 minus the pre-calculated `context_window.used_percentage`, and `context_window.context_window_size` tells her the maximum window in tokens.

Next come the rate limits. `rate_limits.five_hour.used_percentage` and `rate_limits.seven_day.used_percentage` run from 0 to 100. To display a reset time, her script converts `rate_limits.five_hour.resets_at` or `rate_limits.seven_day.resets_at` from Unix epoch seconds.

For settings, she prints markers from `fast_mode` and `thinking.enabled`, which say whether fast mode and extended thinking are enabled. With vim mode on, `vim.mode` reads `NORMAL`, `INSERT`, `VISUAL` or `VISUAL LINE`. On days when she launches with `--agent` or has agent settings configured, `agent.name` supplies the agent's name.

The effort segment surprises her at first. Using `ultrathink` leaves `effort.level` unchanged, because the field reports the session's reasoning effort and ignores levels set by `ultrathink`, a skill or a subagent. Its values are `low`, `medium`, `high`, `xhigh` and `max`. A level she changes appears even before it starts. If she picks one that the model doesn't support, she sees the level Claude Code ran instead, and a level in `CLAUDE_CODE_EFFORT_LEVEL` is the one shown. On a model without the effort parameter the field is absent, so her script omits the segment.